A recruiter named Tom spends his day in Chrome and wants Claude to work on tasks in a panel next to the pages he has open. A friend on a Pro plan does exactly this, but at Tom's company, which is on an Enterprise plan, it doesn't work. An owner there has told him that the browser extension was already allowed.

Tom is looking for Claude Cowork in the Claude in Chrome side panel. Claude in Chrome is the extension that lets Claude use a person's own Chrome browser, and Cowork in its side panel is available on all paid plans. Enterprise plans have an extra condition: an owner needs to enable two things, Claude in Chrome and Cowork in the cloud, which runs sessions on Anthropic's infrastructure. Enabling only the first isn't enough, so Tom should ask the owner to enable Cowork in the cloud as well.